**What arrives with a new MCP specification**

By the time a new Model Context Protocol (MCP) specification appears, Tier 1 SDKs are expected to have published stable support for it already. The specification is dated, since protocol versions continue to use a date-based format. It comes with release notes, guidance on implementation and migration, and the summary of SDK readiness. All of these go out together at the Release milestone, 0 months before release, as laid out in SEP-3398, the MCP process proposal accepted 2026-10-14.